Fail loudly or continue with less reasoning: Claude Fable 5.2 offers both responses to a failed prefix check, which occurs when thinking blocks return after earlier content was edited. Failing with a 400 error is the default, `"error"`, and suits production systems where any mismatch signals a bug. Continuing means `"drop_block"`, sent with the beta header `thinking-binding-controls-2026-08-01`; the affected blocks are removed and output tokens can go up, so it isn't a long-term choice. Both values belong to the setting `prefix_mismatch_behavior`.